Firmware engineers at a drone maker want an assistant that hunts for bugs in their GitHub code. Their current plan is to tell it, in the first message, to clone the project itself.

Claude Managed Agents (beta, header `anthropic-beta: managed-agents-2026-04-01`) can mount the repository as a session resource. In the CreateSession body, an entry of type `github_repository` goes into `resources`:

```json
"resources": [
  {
    "type": "github_repository",
    "url": "https://github.com/owner/repo",
    "authorization_token": "ghp_...",
    "checkout": { "type": "branch", "name": "main" }
  }
]
```

Both `url` and `authorization_token` are required. The `checkout` can name a branch, as above, or a commit with `{"type": "commit", "sha": "..."}`, and omitting it gives the default branch. This example sets no `mount_path`, so the code is mounted at `/workspace/<repo-name>`, which here is `/workspace/repo`. Supplying the optional `mount_path` puts it at the path given.